List chats and Get chat messages are the two Compliance API endpoints used in sequence to retrieve Claude Enterprise chats. List chats, `GET https://api.anthropic.com/v1/compliance/apps/chats`, pages through metadata only: `id`, `name`, `created_at`, `updated_at`, `deleted_at`, `href`, `model`, `organization_uuid`, `project_id`, `user`, and `tags`. Get chat messages, `GET /v1/compliance/apps/chats/{chat_id}/messages`, then fetches one chat's content, attached files, and inline artifacts, which are structured documents Claude generates inside a chat.